An implied share price is the end point of six tasks. They begin with collecting historical financials and market data, continue through Bear/Base/Bull revenue projections and a model of operating expenses and free cash flow, and move to a CAPM-based calculation of WACC, the weighted average cost of capital. The cash flows are then discounted, terminal value is calculated, and the result is bridged to equity value. The DCF command in Anthropic's financial-analysis plugin (anthropics/financial-services) assigns this work to `skill: "dcf-model"`.